A Zoom whiteboard link holds two values that could each be mistaken for the identifier Zoom Whiteboard MCP expects. Take the example from the partner-built Zoom plugin for Claude:

```text
https://us05whiteboard.zoom.us/wb/db/6iktP8hJT3e5qaCuwFuAGg/p/180968285929472
```

The number after `/p/`, here `180968285929472`, is the wrong value to use. The segment following `/wb/db/`, here `6iktP8hJT3e5qaCuwFuAGg`, is the correct MCP `whiteboard_id`.